A legal-research product added a timer that sends "keep going" whenever its agent falls quiet after kicking off case-law searches. The engineers want to know whether the nudge is needed.

For this kind of quiet, it isn't. With async tools in Claude Managed Agents (beta, header `managed-agents-2026-04-01`), the agent starts scripts that make its tool calls, and it pauses by design after any response that does nothing but start scripts, or that uses no tool at all. Three things end the pause: output from a script, the end of a script, or an arriving message. A call turning into an MCP Task can end it too. The first search output therefore wakes the agent without help.

Two cases skip the pause. When a response that starts scripts gets cut off, or a script fails to start, the agent carries on immediately.